Dina runs a small translation bureau and has a Python script that builds raw HTTP requests to Claude by hand, typing out the URL and unpacking the JSON reply herself. Every change to the script risks a typo in the path.

The Anthropic Python SDK already wraps this request. Its Messages resource has a method, `client.messages.create(**params)`, that sends `POST /v1/messages` and returns a `Message` object. Here `client` is the SDK's client object, and `params` holds the request's parameters, passed as keyword arguments.

```python
def ask_claude(client, params):
    message = client.messages.create(**params)  # POST /v1/messages
    return message  # a Message
```

With this function in place, Dina can delete her hand-written URL. The rest of her script receives a `Message` from `create` and works with that type instead of a parsed dictionary.